# Troubleshooting: a Claude Enterprise member is missing a surface, a model or an effort level

**Symptom: a colleague has Claude Cowork and this member doesn't.**
Compare their roles. A surface is a place where members use Claude, and people on built-in roles get every surface that is on for the organization. Someone on a Custom role gets only the surfaces granted to that role. If the surface is already on organization-wide, attach it to the role applied to the member's group. All Custom-role members of the group receive it, not only the person who asked. As long as it is left off the role, the group doesn't gain access.

**Symptom: a model is absent from the model picker.**
There are two places to check. The model may be turned off organization-wide, which removes it for everyone. Or the member's custom role may have been given a subset of models, in which case its members see only that subset. Role-level limits of this kind apply only to Custom roles, so they can't explain a missing model for someone on a built-in role.

**Symptom: Haiku still appears after models were restricted.**
This is expected. Haiku models are always available and can't be turned off.

**Symptom: a member can't select a higher effort level.**
Effort is the amount of work the model puts into a response. The organization can set an effort cap on each model that binds every member, and a custom role can additionally cap the highest level its members may pick on each model. Raising the role's limit helps only up to the organization's cap for that model, because no custom role can allow more than that cap.